**Briefing: Claude's voice mode and dictation add languages (December 17, 2026)**

Anthropic posted an entry to the Claude changelog on December 17, 2026, titled "More voice and dictation languages." The entry is marked Beta and filed under the product Claude and the feature Voice. It announced that two spoken-input features had begun working in more languages: voice mode, in which a person talks with Claude, and dictation, in which a person speaks a prompt. In Anthropic's words, the change means that "you can talk with Claude or speak your prompts in more of the languages you use."

*Status and plans.* The beta label applies to voice mode and dictation in languages other than English. As of the announcement date, that beta covered all plans, including Free, Pro, Max, Ultra, Team, and Enterprise. A person on the Free plan was therefore included alongside a member of an Enterprise organization.

*Platforms.* The two features differ in where they run. Voice mode works in four places: Claude for iOS, Claude for Android, Claude Desktop, and the web. Dictation works in the two mobile apps, Claude for iOS and Claude for Android.

Plan and platform are separate questions. The plan list is the same for both features, while the platform list depends on which feature a person wants. Someone with the iOS or Android app has both voice mode and dictation, and someone working in Claude Desktop or a browser has voice mode listed for that platform.